The quickest way to let a quality lead at a translation service browse stored conversations would be read access to the whole bucket. That grant is too wide.

In an Amazon S3 bucket for Enterprise Frontier Safeguards (EFS) on Claude Platform, transcripts are under `transcripts/`, and review files are under `review-cases/`, `review-responses/`, `review-summaries/` and `review-notices/`. Access goes in the user's own IAM policy, and nothing in the CloudFormation stack changes. The user needs:

- `s3:GetObject` under those folders;
- `s3:ListBucket`, limited to those folders by an `s3:prefix` condition;
- `kms:Decrypt` on the bucket's KMS key.

Reading a file's earlier versions also takes `s3:GetObjectVersion` and `s3:ListBucketVersions`, with the same limits.

The folder limits matter because that one key also encrypts the files of retained data. The quality lead should receive no S3 grant on any other folder.